**Context7 plugin: connection to a hosted MCP server**

The Context7 plugin links Claude Code to an MCP server that Context7 hosts remotely. The server, which provides the plugin's library-lookup and documentation tools, is reached at this address:

```
https://mcp.context7.com/mcp
```

Because the server runs remotely, the user's machine does not need Node.js, npm or npx for the plugin to work. Upstash maintains the plugin, which is listed among the third-party entries of Anthropic's claude-plugins-official repository on GitHub.